**Image limits for Claude on Amazon Bedrock**

The image limits given in the Claude Academy course "Claude with Amazon Bedrock" cover three things: count, file size and dimensions.

- A single request can hold up to 20 images. The count covers all messages in the request together, so it is not a per-message allowance.
- The maximum image size is 3.75MB.
- The maximum height or width is 8000px.

These are the constraints to check before adding image parts to a request that uses Claude's vision capabilities.